**Kind `unrelated`, pattern `foreign_prefix`**

`foreign_prefix`, kind `unrelated`, appears in the Claude API's preserved thinking diagnosis when a block from another conversation has been replayed. Since the conversations are different, no pair diff exists. Inspect session keys and multiplexed stores, and repair the session keying. The label shows on long conversations; a short conversation with the same bug reports an ordinary `multiple` / `system_and_tools_changed`.